**`invalid_request` and `unauthorized_client` at the revocation endpoint**

`invalid_request` and `unauthorized_client` are two of the JSON errors from the Claude Platform OAuth (beta) revocation endpoint, `https://auth.claude.com/v1/oauth/revoke`. Parameter causes of `invalid_request` are sending none or more than one of `token`, `connection_id`, and `user_profile_id`, a malformed ID, or a credential in the URL query string. `unauthorized_client` means your app isn't set up for the request; contact Anthropic support, or your Anthropic account team if you have one.